A platform engineer's team reaches Claude through a gateway set in `ANTHROPIC_BASE_URL`. Their Claude Code v2.1.220 keeps cutting answers off as stalled, although her logs show the server's keep-alive pings still flowing.

The failure is the one that current versions word as `The response stopped arriving` (`Response stalled mid-stream` before v2.1.227). It means the connection stayed open but stopped delivering data, so the streaming idle watchdog, which monitors for silent streams, aborted it.

Before v2.1.222, Claude Code counted only parsed response events on gateways reached through `ANTHROPIC_BASE_URL` or `ANTHROPIC_AWS_BASE_URL`, so it could report this failure while pings were still arriving. Upgrading stops those spurious timeouts on those routes.

Gateways reached through a provider base URL such as `ANTHROPIC_BEDROCK_BASE_URL` are different: the byte watchdog doesn't wrap them.